**Checking the state of a Bash result before using it**

Before processing what a command returned, a Python Agent SDK application may need to know three things: whether the command was cut off, whether its output is image data, and whether it is running as a background task. Claude Code's `Bash` tool result answers them with `interrupted`, the optional `isImage`, and the optional `backgroundTaskId`, which supplies the ID of that background task.

```python
def bash_state(result: dict) -> str:
    if result.get("backgroundTaskId"):
        return f"background task {result['backgroundTaskId']}"
    if result["interrupted"]:
        return "interrupted"
    return "image" if result.get("isImage") else "text"
```